**How to steer a working session with Claude Code 2.1.275**

These steps use features added or changed in Claude Code 2.1.275, in the terminal and in the VS Code extension.

1. **Interrupt and deliver queued messages.** When messages are queued while Claude is partway through a turn, press the send-now key: ctrl+enter, or ctrl+x ctrl+s. The current turn is interrupted and all queued messages are sent at once. Sent and queued messages stay gray until the model receives them.

2. **Show Claude an image.** Paste or attach it. The image is saved where Claude can open it as a file without a permission prompt, and that holds in Desktop and VS Code too. In VS Code, an attached image can be sent with no typed text at all.

3. **Review an edit piece by piece.** In VS Code, open the proposed-change diff tab. Accept and reject buttons appear under each change, so one change can be kept and another declined.

4. **Tidy saved memories.** The Memory dialog in VS Code now lets you view, edit and delete a saved memory inside the dialog.

Two background changes need no action. Editor windows and non-interactive sessions on one machine now share a plan-usage read made in the last minute, where previously each one called the usage endpoint. In a hosted session, a permission prompt left unanswered stays up after a container restart, and the session does not ask again.